**Root-level plugins and git submodules**

A plugin at the marketplace root, with `"source": "./"`, gets every git submodule or none in Claude Code v2.1.295 or later. All are fetched when one of these points into any submodule:

- a component directory at the root, such as `skills/`, `hooks/`, or `bin/`
- a path in the plugin's marketplace entry, in `plugin.json`, or in a config file such as `.mcp.json` or `hooks/hooks.json`
- a symbolic link committed to the repository
- a submodule's path, such as `vendor/tool`, written in a config file or in a file under a component directory